**Effort level that survives a change of model**

The effort level you are using in Claude Code carries over when a flagged message causes the model to change without your choosing it. Taking on the incoming model's default effort was the behavior that this replaced. The change applied to automatic model switches after a flagged message and was part of the October 1, 2026 release, Claude Code 2.1.287.